Anthropic's best practices for Claude model deprecations number four. First, check the documentation regularly for deprecation updates. Second, test applications with newer models well before the current model's retirement date, the day from which requests to it fail. Third, update code to use the recommended replacement model as soon as possible. Fourth, contact the support team for help with migration or with any questions.